**A credential-sounding error on a request with no credential**

You sent a change to a Bundle's domain entries and touched no credential, yet the error code mentions credentials. The message is "match.hosts: a network rule of the organization that this API cannot change blocks requests to a host", where "network rule" means a domain entry. This is expected: the Claude Tag API uses `credential_host_restricted` for domain entry requests as well as credential requests. That API is in beta, and only Claude Enterprise organizations have it.